**What value do I give the Bedrock service tier setting for plain on-demand? Something like `on-demand` or `standard`?**

Neither. For on-demand, leave the key unset. In Claude Desktop on 3P, `inferenceBedrockServiceTier` ("Bedrock service tier" in the app) is an enum with only two accepted values, `flex` and `priority`. Whichever you choose is sent as the `X-Amzn-Bedrock-Service-Tier` header. The key has been supported since version 1.5186.0. You can set it in an MDM profile or the local configuration file, return it from a bootstrap server, or use the Admin Console.